**Q: I'm new to licensing. What are the usual choices for a Claude Code plugin, and what do I write if mine is closed source?**

For a proprietary plugin that is not open source, set the `license` field in `plugin.json` to `"UNLICENSED"`. The manifest reference in Anthropic's plugin-dev plugin lists six common values and characterizes each one:

- `"MIT"` is permissive and a popular choice.
- `"Apache-2.0"` is permissive with a patent grant.
- `"GPL-3.0"` is copyleft.
- `"BSD-3-Clause"` is permissive.
- `"ISC"` is permissive and similar to MIT.
- `"UNLICENSED"` is proprietary, not open source.

A closed-source plugin would declare:

```json
{
  "license": "UNLICENSED"
}
```